Teams that reach Claude through a cloud provider can still have it discover tools on demand. Microsoft Foundry, Claude Models on Google Cloud in both its Anthropic managed and Google managed forms, Claude Platform on AWS, and Amazon Bedrock all offer the capability as stable, just as the Claude API does. Code that targets bedrock-runtime has to use InvokeModel, because the Converse API doesn't provide it. The capability is the tool search tool, for Claude 4.5 and later models.